**If the Claude API compares my requests for cache diagnostics, is it keeping a copy of my prompt text to do so?**

It keeps no raw prompt content for this. Cache diagnostics, which locates the cause of prompt cache misses, compares fingerprints of requests. A fingerprint holds only two kinds of data: hashes and token-count estimates. Further limits apply to these fingerprints. They are retained for a limited time, they are scoped to your organization and workspace, and they serve no purpose other than the comparison. The API also creates them only for requests that opt in by including the `diagnostics` object, so a request without that object leaves no fingerprint behind.